**Q: Zoom Meeting SDK, Windows: `onAuthenticationReturn()` gave me 3. What do the low-numbered codes mean?**

Code 3 is `AUTHRET_OVERTIME`, meaning the JWT token has expired, so regenerate it with a fresh timestamp. The Zoom plugin's troubleshooting checklist, in Anthropic's knowledge-work-plugins repository, lists codes 0 through 3 as follows:

| Code | Enum value | Meaning | What to do |
|---|---|---|---|
| 0 | `AUTHRET_SUCCESS` | Success | Nothing |
| 1 | `AUTHRET_KEYORSECRETEMPTY` | JWT token or app secret is empty | Verify that the token string is not empty |
| 2 | `AUTHRET_JWTTOKENWRONG` | Invalid JWT format or signature | Regenerate the token and verify app credentials |
| 3 | `AUTHRET_OVERTIME` | JWT expired | Regenerate with a fresh timestamp |